`bedrock-runtime` is the Amazon Bedrock listing that covers the InvokeModel API. It supports per-message effort, a beta way to set a new effort level mid-conversation with a `system` message, on Claude Fable 5.2, Claude Mythos 5.2, Claude Fable 5.1, Claude Opus 5.6, Claude Opus 5.5 and Claude Sonnet 5.6. Requests opt in through the body instead of a header:

```json
"anthropic_beta": ["mid-conversation-output-config-2026-07-01"]
```